**Comparison: three ways the Product Pricing for Etsy plugin handles fees**

The Claude marketplace listing for Product Pricing for Etsy describes a plugin that shows Etsy sellers all the Etsy fees for their country, what they have left, and what price delivers the profit they want. Three of its skills, the individual tasks packaged in the plugin, approach those figures from different starting points.

| Skill | Starts from | Produces |
|---|---|---|
| calculate-etsy-fees | An order and a country | All Etsy fees and the profit |
| price-for-target-profit | A chosen profit or margin | The Etsy price needed to earn it |
| explain-etsy-bill | An Etsy payment account or monthly statement | An explanation of the charges, totals by type, and what is left |

The first two run in opposite directions. With calculate-etsy-fees, an order goes in and profit comes out after listing, transaction, payment processing, regulatory and Offsite Ads fees. It suits a seller asking how much they keep or what Etsy takes. With price-for-target-profit, the seller picks the profit or margin first, and the skill finds the price that earns it after all fees and costs. That makes it the skill for questions about what to charge, how to price an item, the minimum price, or break-even on Etsy.

The third skill works from Etsy's own records of fees and charges. A seller who wonders what a fee line means, or why Etsy charged them, is the intended user of explain-etsy-bill.